**`read_page` shows nothing useful for a widget embedded in a cross-origin iframe. Is Claude stuck?**

No, this is the case coordinates are for. With the Claude API's browser use tool (`browser_toolset_20260801`), some content often has no useful node in the accessibility tree. Elements inside cross-origin iframes are one example; others are canvas-rendered interfaces, embedded video or remote-desktop surfaces, and heavily virtualized lists.

For such content, supported models such as `claude-opus-5-5` work from `screenshot` and `zoom` images and click by viewport-pixel coordinate, with a target like `{"type": "coordinate", "x": 540, "y": 410}`. Your executor has one extra job: it resolves which frame the coordinate lands in. Where the page does have a usable tree, element references remain the preferred way to target.